SEP-990, a Final Model Context Protocol (MCP) proposal created on 2025-06-04, describes an extension for authorizing MCP clients inside corporate environments. The goal it sets is authorization that is both secure and interoperable. To get there, the extension relies on the enterprise identity infrastructure the organization already has, namely its identity provider (IdP). The proposal records the design as accepted, so the current MCP specification governs actual requirements.